# Why SEP-2575 Removed the MCP Initialization Handshake

SEP-2575, "Make MCP Stateless", is a Standards Track proposal for the Model Context Protocol (MCP), created on 2025-06-18 and now Final. It records the design as it was accepted. For authoritative requirements, the current MCP specification takes precedence.

When the proposal was written, an MCP client and server could not exchange any resources until they had completed a mandatory 3-way initialization handshake. That exchange settled three things: the MCP protocol version, the server's capabilities together with `serverInfo`, and the client's capabilities together with `clientInfo`.

The proposal raised two objections to this arrangement. First, the handshake forced both sides to establish state that was expected to last through all later communication between them. Second, packing several negotiations into one opening phase suggested that they belonged together, and in particular that exchanging capabilities required a mandatory connection lifecycle.

SEP-2575 answers by making MCP stateless-first. It removes the handshake and unbundles the jobs it did into discrete, stateless components. Metadata that was once negotiated at the start must instead travel with every request, so each request is self-contained and can be understood without earlier ones.

These principles are meant to hold on every transport. The proposal asks for the `stdio` and `http` implementations to stay in sync, and it gives three reasons. Developers learn the core protocol semantics once and apply them everywhere. Libraries and tools that do not depend on a particular transport become simpler to build. The protocol also avoids fragmenting into transports that behave in fundamentally different ways.